# Decision guide: where to control models in a Claude Enterprise organization

A Claude Enterprise organization that uses Claude Code can configure models in three places, and each one reaches different sessions. In Claude Code managed settings, `availableModels` is the list of models that are available.

| Place | What it reaches |
|---|---|
| A `managed-settings.json` file | Only sessions that run on the device that has the file, including local Cowork tasks |
| An `availableModels` list in Organization settings > Claude Code > Managed settings | Also applies to Claude Code cloud sessions, but not to Cowork or the unified Claude experience |
| Organization settings > Models | Controls which models are available in Cowork and the unified Claude experience, and holds the organization default model |

**You want one starting model across Claude Code surfaces.** Set the default in Organization settings > Models and nowhere else. Anthropic recommends this over also setting it in Claude Code managed settings, for consistent behavior across all Claude Code surfaces.

**You want a model list that covers Claude Code cloud sessions.** Set `availableModels` in Organization settings > Claude Code > Managed settings. A file on a laptop won't do this, because it governs only sessions running on that laptop.

**You want to limit the models in Cowork or the unified Claude experience.** Use Organization settings > Models. The `availableModels` list under Claude Code > Managed settings has no effect on those two.

Primary Owners, Owners, and members whose custom role grants the Identity & Access permission can manage the default model settings in Organization settings > Models.